**Finance question: is a Claude user profile a billing account for my customer?**

We're about to create profiles for a few hundred clients and I need to know whether that reroutes charges.

**Answer:** Creating them doesn't do that by itself. User profiles on Claude Platform let Anthropic tell each end customer's requests apart from yours and from other customers', and on their own they leave billing and pricing unchanged. The connection to billing appears only if you use Linked billing. In that case the user profile takes on a second job: it is how you identify which customer to bill.